**What should my prompt contain if I want Claude to score how risky a comment is, rather than answer yes or no?**

Include three things: the message, your unsafe categories, and instructions for judging risk. Anthropic's Python content moderation example, `assess_risk_level`, tells Claude to choose a level according to its confidence that the message should be moderated under those categories: 0 for no risk, 1 for low, 2 for medium and 3 for high. The prompt then requests only a JSON object. This is its format block, with braces doubled because it sits in a Python f-string:

```text
{{
  "risk_level": <Numerical field denoting the risk level>,
  "categories": [Comma-separated list of violated categories],
  "explanation": <Optional. Only include if risk level is greater than 0>
}}
```

Since `explanation` is optional, the Python code reads it with `assessment.get("explanation")`.